**Same `thenApply` line, different threads**

One line of Java can run its callback in two places, depending on when the callback is attached:

```java
client.async().messages().create(params).thenApply(message -> message.content());
```

Here `client` is an `AnthropicClient` and `params` a `MessageCreateParams`. If the future were already complete at the moment of attachment, the attaching thread would run the lambda itself. If the Claude API call is still pending, the lambda waits, and the Anthropic Java SDK later runs it on the executor that also launches async requests and handles their responses. That executor is the client's completion executor.